**My project tagging job works from the office, but on a new server the same Claude Admin API key gets a 403 with `ip_not_in_allowed_range`. Did the key lose a permission?**

The error code points at the network address of the request. In the project tags beta (beta header `ce-project-tags-2026-10-09`), `ip_not_in_allowed_range` is a `403` error meaning that the request came from outside your organization's IP allowlist, the set of addresses that it permits. Send the request from an allowed address.

A missing scope looks different: the Admin API returns a `403` error with no error code. Checking `error.details.error_code` tells you which of the two cases you have.